**How do I let Claude both run scripts and upload files in my browser agent?**

*I have my own driver for the browser toolset in the Anthropic Python SDK. What does the constructor call look like with both features on?*

Your driver subclass has to implement `javascript_exec` and `file_upload`. Then enable each in `configs` and pass a `confirm` approval callable. Uploads additionally need a `file_policy`. The browser toolset is in beta.

```python
from anthropic.tools.browser import BetaLocalFilePolicy

browser = MyBrowser(
    backend,
    configs={"javascript_exec": {"enabled": True}, "file_upload": {"enabled": True}},
    confirm=make_confirm(),
    url_policy=url_policy,
    file_policy=BetaLocalFilePolicy(
        upload_roots=["/task/uploads"],
        download_dir="/task/downloads",
        expose_download_paths=False,
    ),
)
```

Here `MyBrowser` is your subclass, `backend` is what it drives, `make_confirm()` is your factory for the approval callable, and `url_policy` is your check on `navigate` URLs. TypeScript takes the options `configs`, `confirm`, `urlPolicy` and `filePolicy`.